# How to connect a personal Microsoft account to Claude

Claude's Microsoft 365 connector accepts a personal Microsoft account, such as Outlook.com, Hotmail, Live, or MSN, if you're on a Free, Pro, Max, or Ultra plan. It gives Claude access to Outlook and OneDrive, and no administrator takes part. These steps don't apply on Team or Enterprise, which support work or school accounts only.

**Before you start.** In some settings, **Auto** among them, Claude can send mail and change files without checking with you. If you want to approve every change yourself, set up approval of changes in Microsoft 365 first.

**Steps.** Use Claude on the web, which is required for connecting a personal account.

1. Go to the Connectors directory at `claude.ai/customize/connectors`.
2. Find **Microsoft 365** and select it to open its page.
3. Select the button that connects your account, such as **Connect** or **Add**.
4. If Claude asks which account to connect, choose **Personal account**. The other option is **Work or school account**.
5. Sign in to Microsoft with that account.

**Confirm the result.** Back in Claude, open `claude.ai/customize/connectors/yours`. Microsoft 365 should be in the list, and it should have no **Connect** button.

**Use it.** One connection is enough. Claude can draw on the account in any conversation where you turn the connector on, and that includes Claude for iOS and Claude for Android.

**Limit or undo it.** You can block individual tools, such as email search, or disconnect the connector altogether. Disconnecting a personal account doesn't revoke the permission you granted to Claude. That permission stays active in your Microsoft account until you remove it at `account.microsoft.com/privacy/app-access`.